# Review Comments on a Proposed Claude Code Console Policy

The change under review edits the Claude Code JSON in the Enterprise Admin Console, for developers on Claude Code 2.1.336 or later. Its author describes four edits, and the reviewer answers each one.

**Edit 1: an organization-wide `PreToolUse` hook that answers `allow` for selected Bash commands.**
Approval removes the prompt: Claude Code runs the call without asking the developer unless a deny or ask rule matches. An approved Bash command also runs outside the sandbox when nothing turns the sandbox on.

**Edit 2: `sandbox.enabled` in the same JSON, "to contain edit 1".**
Change requested. That key in the console's JSON doesn't turn the sandbox on. Use the computer's managed settings, or list hosts in **Allowed egress hosts** and leave out any `*` entry. The description should also stop claiming full containment. Approved commands still run outside the sandbox on native Windows, wherever the sandbox can't start, and when a developer excludes the command from the sandbox.

**Edit 3: a different hook in one group's policy, "to replace the organization-wide hook".**
Nothing is replaced. A policy's hooks add to the organization-wide hooks, so that group gets both.

**Edit 4: `disableAllHooks` set to `true` in another group's policy, "to pause only our hook".**
The effect is broader than described. For that group, it turns off the console's hooks and status line, and the developers' own hooks and status lines go with them. It doesn't reach the computer's managed settings, whose hooks and status line keep running.